`user.tool_confirmation` is the event that a client sends to answer a paused tool call in Claude Managed Agents. It carries `tool_use_id`, set to the paused event's `id`, and `result`, either `"allow"` or `"deny"`. You write the approval logic, shown here as `approve()`: it can ask a person or apply your own rule, and it should deny when the run is unattended.

```typescript
await client.beta.sessions.events.send(session.id, {
  events: [
    {
      type: "user.tool_confirmation",
      tool_use_id: event.id,
      result: (await approve(event)) ? "allow" : "deny",
    },
  ],
});
```